**Tidying up our Claude Managed Agents reconnect code. Which check comes first in the loop, the type filter or the seen-ID test?**

The type filter goes first. The Python reconnect loop for Claude Managed Agents (beta) moves past `event_start` and `event_delta` events before it touches `event.id`. Delta previews, which show text while the model is still generating it, aren't enabled on that connection:

```python
for event in stream:
    if event.type == "event_start" or event.type == "event_delta":
        # Delta previews aren't enabled on this connection.
        continue
    if event.id in seen_event_ids:
        continue
    seen_event_ids.add(event.id)
```

In this loop, `stream` comes from `client.beta.sessions.events.stream(session.id)`, and `seen_event_ids` holds the IDs returned by `client.beta.sessions.events.list(session.id)`. Only events that pass the filter reach the deduplication step.